Claude Sonnet 5.6 follows formatting instructions very closely, and that includes instructions forbidding lists. A prompt that restricts ordered or unordered lists in favor of prose can therefore suppress structure the content needs. If you want lists in responses from Claude Sonnet 5.6, take the rules against them out of the prompt.